**Where does /loop run in Claude Code, and what can it access?**

*I've been treating `/loop` as a background service that keeps going on Anthropic's side after I close everything. Do I also have to set up MCP servers for it separately?*

Neither assumption holds. `/loop`, the Claude Code skill that repeats a prompt, runs on your own machine. It needs that machine to be on, and it needs an open session.

There is no separate setup for tools or permissions. A `/loop` task inherits its MCP servers and its permission prompts from the session, and it can access your local files. Its minimum interval is 1 minute.

For something that runs with no machine and no session, create a cloud scheduled task instead.